# Migration checklist: moving an existing tool list to Claude API tool search

An application that already passes dozens of tools to the Claude API can adopt the tool search tool (Claude 4.5 and later models) by changing flags on its definitions. Tool search lets Claude discover tools on demand. Work through these steps after adding a tool search entry to `tools`.

**1. Flag the rarely used tools.** Add `"defer_loading": true` next to `name`, `description` and `input_schema`:

```json
{
  "name": "search_files",
  "description": "Search through files in the workspace",
  "input_schema": {
    "type": "object",
    "properties": { "query": { "type": "string" } },
    "required": ["query"]
  },
  "defer_loading": true
}
```

A flagged tool reaches Claude's context only after a search discovers it. An unflagged tool is in context immediately.

**2. Leave some entries unflagged.** The tool search tool itself must never be deferred. The 3–5 tools that get called most often should also stay non-deferred, which lets Claude call them with no search step.

**3. Delete nothing from the request.** The flag governs the context window and not the payload. Each request still carries the complete definition of every tool, deferred or not, since the API runs the search and expands `tool_reference` blocks (pointers to discovered tools) from those definitions.

**4. Treat toolsets separately.** For `computer_toolset_20260801` and `browser_toolset_20260801`, the flag goes on each member tool within the entry's `configs` object. Placing it on the entry gets the request rejected. All enabled members must resolve to one value, because the toolset defers as a unit and all enabled members load together on discovery.

**5. Check strict mode.** On Claude 5.5 and earlier models, strict mode's grammar is built from the whole tool list, so adding `defer_loading` does not cause the API to recompile that grammar.